In early 2026, proposals to retire parts of the Model Context Protocol (MCP) had no procedure behind them; examples were #1540, on consolidating `Resource` and `ResourceTemplate`, and SEP-2577, on deprecating roots, sampling, and logging. Implementers were also unsure whether "soft-deprecated" differed from "deprecated" and how much time either gave before removal. The Core Maintainers agreed on April 1, 2026 that MCP needed "a formal versioning status and a defined deprecation cycle", with "direction agreed, mechanics TBD." Those mechanics were proposed in SEP-2596, created on 2026-04-17.